Besides safety evaluations, the Claude Opus 5 system card records the deployment decisions made for the model. Both subjects sit in this single document, whose address is https://www.anthropic.com/claude-opus-5-system-card. A reader who opens the card for the evaluations of Claude Opus 5 therefore has the deployment decisions at hand too. Lifecycle status and retirement commitments are a different topic, and Claude Platform publishes those for every Claude model on its "Model deprecations" page.